A stored fraud decision should show who made it and what the agent had suggested. In the Claude Cookbook's MongoDB Atlas recipe for Claude Managed Agents, a case sent to a human comes back with the reviewer's verdict, and the agent is instructed to pass it to `record_decision` along with its own earlier suggestion in `recommended_decision`. The reviewer is stored as "human" for such cases and as "agent" for all others, in `reviewed_by`. The Python handler `_record` makes that choice from one tool input, `escalated`, which the agent sets to true:

```python
reviewed_by="human" if inp.get("escalated") else "agent",
escalated=inp.get("escalated", False),
recommended_decision=inp.get("recommended_decision"),
```